# Pre-Submit Checklist for Claude Tag Domain Entry Bodies

Run through these checks before sending a domain entry to the Claude Tag API (beta, Claude Enterprise organizations only). A domain entry is a Bundle's allow or block rule, and its `match` object selects the requests that the rule affects.

**Shape**

- `hosts`, `ports`, `methods` and `path_patterns` are each a list.
- `hosts` is present. It is the one field without a default.
- The lists are meant to apply together. A request has to fit at least one item in every list, so fitting the host alone isn't enough.

**Hosts**

- No item contains a scheme, a port or a path. `https://example.com:443/docs` becomes `example.com`, and the port and path move to `ports` and `path_patterns`.
- The form fits the intent. `example.com` is that host only. `*.example.com` is everything beneath it, however deep, without `example.com` itself.
- Every name has a dot. The API turns down `localhost`.
- No wildcard sits over a top-level domain. The API turns down `*.com`.
- `*`, which matches all hosts, appears only in an allow entry and has no other host beside it.

**Ports and paths**

- Port numbers lie between 1 and 65,535.
- `"ports": null` appears only in block entries, where it means every port. An allow entry needs a list.
- `"path_patterns": null` is used only when every path should match.

This body fails three checks:

```json
{"match": {"hosts": ["*", "localhost"], "ports": null}, "action": {"type": "allow"}}
```

`*` shares the list with another host, `localhost` has no dot, and an allow entry's `ports` can't be `null`.